Whether a returned `memory` or `memory_version` carries its text `content` is a setting with two available values, "basic" and "full". Retrieve operations default to `full`, while list, create and update operations default to `basic`. Choosing `full` on a list operation caps each page at 20 items. In the Anthropic Terraform provider, the `anthropic_beta_bedrock_memory` data source, which reads a text document from a memory store, exposes this setting as its optional `view` argument.

```hcl
view = "basic"
```